Employees might keep chatting with Claude, by text or in voice mode, for up to 1 hour after Anthropic loses the ability to reach their organization's key. From then on their messages fail until the key can be reached again. The reason is that on Claude Enterprise, chat and voice mode messages are among the requests that store data under a customer-managed encryption key (CMEK), which lives in the organization's key management service.